Priya, a freelance illustrator, belongs to her own studio's Claude organization and to a publisher's organization, which manages Claude Desktop through the Enterprise Admin Console. Her studio doesn't use that console. When she opened Claude Desktop, it landed in the studio's organization and asked whether she wanted to move. She was mid-deadline, dismissed the question, and now wonders why it never came back.

This is how Claude Desktop handles a user who is in an admin console organization and also in one that doesn't use the console. The app opens in the organization without the console and offers **Switch and restart** or **Not now**. Choosing **Not now** stops the prompt on that device. Priya hasn't lost access to the publisher's organization: she can switch to it from the account menu whenever she is ready.